**Continue with Claude** appears in a dialog box in Claude when a person adds a connector, either from its listing or from a suggestion in a chat. It belongs to signing in with Claude (beta). A listing has the dialog box off until the developer asks Anthropic to turn it on. Certain people never see it, including members of Claude Enterprise organizations and people on the Claude mobile apps.